A cleaning company owner has several oddities on this week's timesheets, spread across different workers, and two customers who will probably pay soon. She would like to approve everything in one click and count that money as in the bank.

Anthropic's Small Business plugin includes the plan-payroll skill, which tells Claude to do neither. The anomaly review, in which each irregularity such as a missing punch is flagged against the person it belongs to, must not be batched. The rule is one decision per person per issue, because each flag is a person's pay.

Expected collections get similar care. The skill tells Claude not to promise collected cash as if it had landed. Money that the overdue-invoice reminders may bring in is projected and must be labeled as projected, so her two likely payments are not shown as received.